**Submitting a spreadsheet to a site with a TypeScript agent**

A task asks Claude to hand a spreadsheet to a web page. Put the spreadsheet in one directory with nothing unrelated to the task beside it, and name that directory in a file policy. Supply an approval callable as `confirm`, which is mandatory here. Make sure your driver implements the upload member, and enable it, since it starts disabled.

```typescript
import { BetaNodeFilePolicy } from "@anthropic-ai/sdk/helpers/beta/toolsets/node";

// MyBrowser (your driver), backend, makeConfirm and urlPolicy are yours to write.
const browser = new MyBrowser(backend, {
  configs: { file_upload: { enabled: true } },
  confirm: makeConfirm(),
  urlPolicy,
  filePolicy: new BetaNodeFilePolicy({
    uploadRoots: ["/task/uploads"],
    downloadDir: "/task/downloads",
    exposeDownloadPaths: false
  })
});
```

That member is `file_upload` of Anthropic's beta browser toolset. The Python SDK equivalents are `configs={"file_upload": {"enabled": True}}` and `file_policy`.